Sessions and scheduled tasks that won't start after Claude Desktop launches can be waiting for the organization's server to send a valid inference connection. In third-party (3P) deployments, v20.24353.0 introduced this on 2027-01-05, and it takes effect after the server has named a connection other than the device's own. The server has to stay reachable for the devices concerned, which are those that set their own inference connection and also a bootstrap URL.